Encrypted in transit and at rest, and not shared with other members unless the user shares them: these are the terms under which Anthropic holds a user's files in Claude Science. The storage location is Anthropic's servers, alongside the chat. An attached dataset is handled this way, and so is any figure, table, or other file that Claude produces during the analysis.